**Q: Our SPIFFE workloads already have X.509-SVIDs. Can I use those to authenticate to the Claude API through federation?**

No. Anthropic's Workload Identity Federation (WIF) takes only the JWT form of a SPIFFE identity, the JWT-SVID, and it does not accept X.509-SVIDs. A workload that currently holds just an X.509-SVID needs a JWT-SVID made available to it before it can federate with Anthropic.

A JWT-SVID is an ordinary signed JSON Web Token (JWT), and its `sub` claim holds the workload's SPIFFE ID. If you run SPIRE, the open-source reference implementation of SPIFFE, the workload can request one on demand through the Workload API and then present it to Anthropic's token-exchange endpoint.